A newly promoted engineering director oversees six squads adopting AI coding tools. She wants a very short list of rules that everyone must follow, and she is unsure what belongs on it.

Fiona Fung, Director of Engineering for Claude Code and Claude Cowork, listed three non-negotiable Claude Code core team principles at Code w/ Claude SF 2026. The first was to relentlessly dogfood the product, meaning to use it oneself: every team member, including cross-functional partners, uses Claude Code and also Claude Cowork. The second was to keep the team as flat as possible. The third was not to hesitate to kill processes that no longer work. When something doesn't make sense anymore, Fung said, team members have explicit permission to question and kill old processes. She called these principles "must dos" and said that small sub-teams had a lot of agency within them.